**`.mcpb` and `.dxt` bundles in Claude Code plugins**

`.mcpb` and `.dxt` files are MCP bundles that a Claude Code plugin can use. Claude Code 2.1.325 (November 13, 2026) moved their unpack location from `.mcpb-cache` inside the plugin's folder to a place under the plugins directory. With that move, plugin folders that are read-only load. A bundle that was fetched by URL downloads one more time.